Two administrators compare notes at a meetup. Yuki can tell how often her colleagues get cut off by spending caps in Claude, with trends over months. Paul opens the same screen for his own company and sees only a couple of current counts, so he suspects that he lacks a setting.

Both are looking at "Blocked by a spend limit", the section at the top of Organization settings > Usage in Claude Enterprise, which shows how often members reach their spend limits. It is built for usage-based Enterprise plans, where consumption is billed separately from the seat fee, and Yuki's organization is on one. Paul's organization has no usage-based seats. Organizations in that position only see how many members are blocked or near their limit right now, which explains his shorter view.